**Real financial data is messy. What guidance does the cookbook's analyzing-financial-statements skill give about gaps in the data and about reading the results sensibly?**

The analyzing-financial-statements skill in Anthropic's claude-cookbooks repository sets out five best practices. Two concern the data: always validate that it is complete before running calculations, and handle missing values appropriately, either by using industry averages or by excluding them. The remaining three concern the analysis. Industry context should be considered when ratios are interpreted, period comparisons should be included for trend analysis, and any ratio that looks unusual or concerning should be flagged.